**Coverage begins at approval, not at application**

While an application is pending, an existing legacy zero data retention (Legacy ZDR) arrangement does not yet cover Claude Opus 5.6. Coverage follows Anthropic's approval, and not every applicant receives it. This affects organizations that have no Anthropic account team to confirm their eligibility and that do not already qualify for Enterprise Frontier Safeguards. The place where those organizations submit the application is the Verification Portal.